**Converting a plain model ID so that it can carry effort**

An agent definition for Claude Managed Agents that names its model as a plain string, `"model": "claude-opus-5-6"`, has nowhere to state an effort level. The fix is to rewrite the value in braces: the old string moves under the key `id`, and the level is added as a second key. That key is `effort`, and it belongs inside the `model` object.

Before:

```json
{"model": "claude-opus-5-6"}
```

After:

```json
{"model": {"id": "claude-opus-5-6", "effort": "high"}}
```